A finance systems administrator at a wholesale furniture distributor has an AI assistant connected to the company's NetSuite account. She wants something she can add to Claude that tells the assistant how to work with that connection, and she starts by browsing the Claude plugin marketplace.

The listing that matches her need is NetSuite AI Companion. It is a plug-in compatible with Claude, and its stated purpose is short: "Guide AI assistants using NetSuite AI Connector." Its audience is therefore assistants that use NetSuite AI Connector, like the one she has set up.

She finds the entry at `https://claude.com/marketplace/plugins/netsuite-ai-companion`. Its description tells her that the plug-in includes a skill called `netsuite-ai-connector-instructions` and that it needs the NetSuite AI Connector Service in order to access NetSuite data.